**Restricting a federation rule to one Okta service app**

To tie a Workload Identity Federation rule to a single Okta service app, take the Client ID that Okta generated when the app was created. Use the whole ID, for example `0oa1b2c3d4e5f6g7h8i9`, and do not append `*` to it. This keeps the rule's access to the Claude API narrowly scoped. The ID belongs in the `subject_prefix` field of the rule's `match` block.